A legal analyst at a regulatory agency has finished drafting a formal letter asking Anthropic to supply documents about Claude. The letter is signed and ready, but she has no named recipient and has been guessing at where to send it. An official request for information or documentation from a government authority or regulator goes to Anthropic's designated email contact for authorities and regulators. That address is reserved for a short list of purposes, and such requests are one of them. She looks it up in the Claude Help Center article "Point of Contact for Authorities and Regulators" and emails the request there. This route fits because the request is official and comes from her agency; inquiries of other types are directed to separate mechanisms.